An empty search result for a deletion does not settle whether Claude content survives. Sessions removed when a user deletes a scheduled task produce no `ccr_session_deleted`. Published artifacts, projects and chats removed by an organization's retention policy produce no `claude_published_artifact_deleted`, `claude_project_deleted` or `claude_chat_deleted`. A change to a setting's default made by Anthropic also goes unlogged. All three are known gaps in what the Claude Compliance API Activity Feed records.